Years of board minutes sit on Dana's drive at a housing cooperative. When she first used Claude projects, one project filled up and refused more files, so she split the minutes into three projects by year range and has hopped between them ever since.

Her workaround dates from the way projects used to behave. A Claude project's knowledge capacity was once bounded by the context window, and after that threshold was reached no further content could be added. Retrieval augmented generation (RAG) for projects changed this. On Pro, Max, Ultra, Team, and Enterprise plans, Dana can keep adding knowledge past the context window limit and the project keeps its full functionality. She can upload the minutes from all three projects into a single one. As the content nears the limit, Claude switches to RAG automatically, giving up to 10x the capacity.